**Before I let CI edit our OIDC issuer entries over raw HTTP: what's the route, and are any issuers off limits?**

In the Claude Admin API, a Workload Identity Federation (WIF) issuer lives at `/v1/organizations/federation_issuers/{issuer_id}`. Send `GET` to read it and `POST` to update it, with the API version header and an `org:admin` OAuth token.

Some issuers are off limits for updates. An OAuth caller can't update one that backs a federation rule whose `oauth_scope` is anything other than `workspace:developer` or `workspace:inference`. The check looks at the rules that depend on the issuer. So if your CI authenticates through an `org:admin` rule, the issuer behind that rule is one your CI can't update through this API, even though its token carries the `org:admin` scope.